**Q: We install Claude Desktop's config file with a script. I figured downloads from remote hosts were restricted by default, so I left that setting out. Is that safe to assume?**

Not in your case. In Claude Desktop on 3P, `remoteFileDownloads` ("SSH and WSL file downloads", an enum available since version 5.1231.0) controls which files users can download from an SSH host or WSL in Code. It takes `all`, `limited` or `none`.

When the key is unset, users can normally download documents, images and small text. With no admin policy, however, unset means `all`, which permits everything but blocked types. For that reason, a configuration file installed by a script should set `remoteFileDownloads` to `limited` explicitly.